`generate_tool_call_response()` on the Claude Python SDK's beta tool runner hands back a turn's tool results before the runner sends them to Claude. Call it inside the `for message in runner` loop when `message.stop_reason == "tool_use"`. The return value is a dict shaped like `{"role": "user", "content": [...]}`. Test each block with `block.get("is_error")`, then either raise an exception to end the loop or log the error and let Claude deal with it.

```python
for message in runner:
    if message.stop_reason == "tool_use":
        tool_response = runner.generate_tool_call_response()
        if tool_response is not None:
            for block in tool_response["content"]:
                if block.get("is_error"):
                    raise RuntimeError(f"Tool failed: {json.dumps(block['content'])}")
```